Written deliverables, meaning the reports, Markdown documents and summaries that Claude Opus 5 saves to disk, are often longer than the files that prior models produced. This tendency is separate from conversational verbosity, which concerns the length of chat replies. A product that includes Claude-authored documents should put explicit length calibration in its prompt, for example:

```text
Match the length of written documents to what the task needs: cover the substance, but do not pad with filler sections, redundant summaries, or boilerplate.
```